**First time touching multiagent config. My lead agent is a `coordinator` with one helper and an advisor. What goes in the update that converts it?**

One agent update with a complete `multiagent` block does it in Claude Managed Agents (beta):

```json
{
  "multiagent": {
    "type": "multiagent_20261001",
    "subagents": {
      "type": "enabled",
      "predefined_agents": [
        { "type": "agent", "id": "agent_01HqR2k7vXbZ9mNpL3wYcT" }
      ]
    },
    "advisor": { "type": "enabled", "model": "claude-opus-5-6" }
  }
}
```

Put your helper's entry under `subagents.predefined_agents` in the form it has today, and put your advisor's model in `advisor`. The `advisor` setting belongs in the block when the agent has an advisor. Everything must go in a single update, since this update replaces the old block. As written, the block omits `workflows` and `subagents.inline_agents`, so both become enabled by default.